**How to check the numbers in a competitive landscape deck**

The `competitive-analysis` skill, part of the Market Researcher agent plugin in Anthropic's financial-services repository on GitHub, has Claude run a quality checklist before finishing a deck. The checks that touch numbers are spread over three of its categories. The steps below gather them in one place; the ordering is for convenience.

1. **Compare the deck with the request.** Under prompt fidelity, Claude confirms that each competitor, each year and each data point the user listed appears in the deck, with exact values and formats as specified. The same category covers slide titles, which must match the user's wording verbatim, and requires charts where the user asked for charts and tables where they asked for tables.
2. **Compare the deck with the source file.** Under data consistency, values from a source file must have been extracted directly, not recalculated.
3. **Check the decimals.** The deck keeps the same decimal precision as the source.
4. **Compare slides with one another.** A given metric must show the same value on every slide where it appears.
5. **Look for citations.** Under content, every number needs a citation.
6. **Check the fiscal period.** All metrics should come from the same fiscal period. If some do not, they must be flagged.

Steps 2 to 4 make up the whole data consistency category. Steps 5 and 6 are the first two items in the content category.